To limit models for Claude Code sessions that use company sign-in, a gateway credential, or a provider other than the Anthropic API and LLM gateway deployments, disabling models in the claude.ai admin console doesn't work, because Claude Enterprise organization restrictions don't reach those sessions. Admins rely on the `availableModels` setting there. Where both controls are in effect, a model must pass both checks: not restricted by the organization, and permitted by `availableModels`.